**`grant_required`** can come back from a Claude Admin API Create Workspace request that attaches a customer-owned Amazon S3 bucket for Enterprise Frontier Safeguards (EFS, in beta). If Anthropic approved only specific workspaces, that approval doesn't cover a new one, and the workspace isn't created. An organization with Legacy Zero Data Retention (ZDR) should contact its Anthropic account team. Any other organization creates the workspace without a bucket, asks the account team to have it approved, and then attaches the bucket.